`JsonMissing.of()` in the Anthropic Java SDK forces the omission of a required parameter, but only for some parameters. On a Messages request to the Claude API, leaving out `model` or `maxTokens` causes both `create()` and `createStreaming()` to throw an exception. Omitting `messages` is treated differently by the two methods: `createStreaming()` throws an exception, whereas `create()` gets an error from the API.